Every call in a real-estate listing generator passes through one helper function that turns on streaming. To preload the long style guide, the developer calls that helper with an output limit of zero and gets an `invalid_request_error` back.

On the Claude Messages API, `max_tokens: 0` pre-warms the prompt cache by reading the prompt and generating nothing. Options that imply output conflict with a zero-token budget, so the request is rejected when it sets any of these:

- `stream: true`
- extended thinking (`thinking.type: "enabled"`)
- structured outputs (`output_config.format`)
- a `tool_choice` of `{"type": "tool", ...}` or `{"type": "any"}`

Here streaming is the cause, so the warm-up needs its own non-streaming call. One caution applies to thinking: a pre-warm should use the same thinking configuration as the real traffic, since a different one can write an entry that later requests never hit.